**docx to pdf through ONLYOFFICE. Which skill, and do I have to wait on the request?**

The `web-converter` skill in the ONLYOFFICE Developer Tools plugin for Claude handles this. It guides calls to the ONLYOFFICE Docs Conversion API (v8.2.0+), which turns a document in one format into another. Converting docx to pdf is one example the skill's description gives, and csv to xlsx is the other. As for waiting, you have a choice: the conversion is requested with a POST, and that POST can be synchronous or asynchronous. For generating new files from a script, the plugin has a separate skill, `web-builder`.